**Worked Example: Listening for Far End Camera Control in the Zoom Video SDK for Web**

Suppose a web application built on the Zoom Video SDK for Web needs to react to far end camera control, in which someone asks to control a camera and a response comes back. The events reference in the video-sdk skill of the Zoom plugin, a partner-built Claude plugin in Anthropic's knowledge-work-plugins GitHub repository, lists three events for this. Far end camera control is one of several groups there, next to command channel, live stream, subsession and whiteboard events, and every listener is attached with `client.on('event-name', handler)`.

The request comes first. When someone asks for camera control, `far-end-camera-request-control` fires with a numeric `userId` and a string `displayName`. Two further fields, the number `currentControllingUserId` and the string `currentControllingDisplayName`, are optional and may be absent.

```typescript
client.on('far-end-camera-request-control', (payload: {
  userId: number;
  displayName: string;
  currentControllingUserId?: number;
  currentControllingDisplayName?: string;
}) => {});
```

The answer arrives through `far-end-camera-response-control`. Besides `userId` and `displayName`, its payload holds the boolean `isApproved` and an optional `reason` typed as `FarEndCameraControlDeclinedReason`.

```typescript
client.on('far-end-camera-response-control', (payload: {
  userId: number;
  displayName: string;
  isApproved: boolean;
  reason?: FarEndCameraControlDeclinedReason;
}) => {});
```

A third listener tracks what the camera can do. A change in camera capabilities triggers `far-end-camera-capability-change`, whose payload pairs a numeric `userId` with `ptz`, a `PTZCameraCapability` value.

```typescript
client.on('far-end-camera-capability-change', (payload: {
  userId: number;
  ptz: PTZCameraCapability;
}) => {});
```

All three payloads carry `userId`, while `displayName` appears only in the request and the response.